Claude Cowork was the product Bristol Myers Squibb (BMS) planned to bring to all of its 30,000+ employees, according to Anthropic's customer case study. The plan followed the adoption of Claude Code, which BMS had first given to its developers and data scientists, and which led the company to expand its rollout. The case study's results list 30,000+ employees, meaning all of them, as having Claude access.